**Fetching one skill's entry from an MCP server**

A host that knows the URI of a single Agent Skill and wants its entry sends that URI to the MCP server, pointing at the skill's `SKILL.md` file, as `params.uri` requires. The method for this is `skills/get`. SEP-2640, the Final-status Skills Extension created 2026-04-23, makes it mandatory for any server declaring `io.modelcontextprotocol/skills`. For a skill named `pdf-processing`, the request looks like this:

```json
{"jsonrpc": "2.0", "id": 5, "method": "skills/get", "params": {"uri": "skill://pdf-processing/SKILL.md"}}
```

Protocol changes made after the SEP was finalized appear in the current specification and its changelog.